Shell commands on the developer's worker, web requests on Anthropic's servers: that split describes a Claude Managed Agents session in a `self_hosted` environment. If the agent greps a log file and afterwards fetches a URL, the developer's worker performs the first step, since it must provide and run the file and bash tools of `agent_toolset_20260401`. The second step never reaches the worker, because `web_fetch` and `web_search` stay with Anthropic in both environment types.